To match a model to a high-volume job such as alert triage, one approach fixes the required accuracy first and only then selects the model with the best cost-performance tradeoff, while assigning the most capable models to the hardest problems. Testing rests on two resources per main workload: a golden dataset (labeled examples) and a sealed holdout set that is never used for tuning. Anthropic's case study attributes this method to Doppel, whose Applied Cyber team of red-team and blue-team specialists keeps both sets.